**Q: I'm a non-lawyer, and nobody has reviewed our annual report yet. What does the entity-compliance skill give me if I say so?**

The entity-compliance skill of the corporate-legal plugin (anthropics/claude-for-legal) has Claude give you a brief to bring to an attorney, in five parts:

- **The filing:** entity, jurisdiction, filing type and due date.
- **The tracker's record of the last filing:** date, fee, and officer/director information last reported.
- **Open questions:** whether officer/director information is still accurate, and whether the registered agent or principal office has changed.
- **What could go wrong:** out-of-date officer information, a missed deadline triggering franchise tax or dissolution, or a fee calculation error.
- **What to ask:** whether a filing is actually needed this year, whether charter amendments or officer changes must be reflected, and who should sign.